**The three sort buckets for ELA exit tickets**

Got it, Almost there and Needs re-teaching are the three sort buckets named in the ELA reference of `k12-lesson-plan-creation`, Anthropic's lesson-planning skill in the anthropics/k12-teacher-skills repository. They apply to student responses on the exit ticket, the single item that forms the last phase of an English language arts lesson. Each response is sorted into one of the three.